A plant automation lead has been asked whether the team could work with its recorded sensor data through Claude instead of opening a separate tool each time. She looks through the Claude marketplace for something that fits and finds a plugin named Timebase Historian.

According to its listing, Timebase Historian is "a time series historian built for easy adoption, fast industrial data ingestion, and millisecond queries." Those three qualities are the listing's own claims about the product. The word historian here names software that holds time-series values, and the plugin's skills describe that content as process history organized into datasets and tags.

The listing offers an "Add to Claude" link for the plugin. Her question about industrial readings over time matches what the listing says Timebase Historian is built to ingest and query.